A cooking-school chat app lets students ask follow-up questions. On one turn, the first Claude model declined and another model answered within the same call. The developer now wonders whether to strip the odd `fallback` block from the stored history before the student's next message.

The block should stay. With server-side fallback, a beta on the Claude Messages API that retries a refused request on another model, the assistant turn goes back with its `fallback` block in place. That block marks where one model handed over to the next. Later requests also keep the beta and the `fallbacks` field. One exception concerns streams: if the first model wrote part of a streamed response, certain blocks are left out.

```python
client = anthropic.Anthropic()

# history holds earlier turns, with the fallback block retained
response = client.beta.messages.create(
    model="claude-opus-5-6",
    max_tokens=1024,
    fallbacks="default",
    messages=history,
    betas=["server-side-fallback-2026-07-01"],
)
```

This example uses the Python SDK.